Policy-starter, a skill in the ai-governance-legal plugin of Anthropic's claude-for-legal repository, marks every choice point in its AI policy draft with a `[review]` flag so that the user decides. The draft's header includes these lines:

```
DRAFT FOR INTERNAL LEGAL REVIEW — NOT FOR DISTRIBUTION
Not for adoption, distribution, posting, or reliance until reviewed, adapted, and approved by [attorney / GC / managing partner / executive committee per the governance team section of the practice profile].
```

The approver is taken from the practice profile, the file in which the team records who approves and who escalates.